Controlling PostHog feature flags through conversation with Claude corresponds to five listed tools. The two with "get" in their names are `feature-flag-get-definition` and `feature-flag-get-all`, and the other three are `create-feature-flag`, `update-feature-flag` and `delete-feature-flag`. These five sit in the tool list of the PostHog connector on the Claude marketplace.